**Q: The token from my `ant` CLI sign-in is short-lived, so I assume I must log in again whenever it expires during my curl sessions with the Claude API?**

Renewal is built into the command that prints the token. Whenever `ant auth print-credentials` runs, it first renews an access token that has expired or is near expiry. A cURL header written like this triggers that step on every request:

```bash
-H "Authorization: Bearer $(ant auth print-credentials --access-token)"
```

The signal to sign in again is a warning from `ant auth print-credentials` saying that it couldn't renew the token. When you see that warning, run:

```bash
ant auth login
```

Your browser opens for the sign-in, and the CLI stores an access token on your computer again.